Running Claude Managed Agents sessions on your own hardware means treating a self-hosted environment as a work queue. A process on the host polls that queue using the environment key, and every claimed session gets its own short-lived Docker container. For a memory store mounted at `/mnt/memory` and synced back, `docker-memory/` puts the Python SDK worker in the container and uses a per-session token so the containers never get the environment key; `docker/` is the baseline done entirely with the CLI. Both live in the `self-hosted-sandboxes/` quickstart.